Someone looking for a way to delete a Zoom Phone setting template will find none among the template operations inventoried by the partner-built Zoom plugin in anthropics/knowledge-work-plugins. What is listed covers creating, reading and editing. On `/phone/setting_templates`, POST adds a template (`addSettingTemplate`) and GET lists them (`listSettingTemplates`). On `/phone/setting_templates/{templateId}`, GET returns details (`getSettingTemplate`) and PATCH applies an update (`updateSettingTemplate`). Those four operations are what the inventory places under the Setting Templates tag.